On Claude Desktop versions earlier than 1.46388.1, a plugin that a Claude for Government administrator has withdrawn remains in place, along with its hooks (actions that run automatically during a session), until the member removes it personally. From 1.46388.1 on, the app takes the plugin away at its next sync of the organization's plugin list. In both cases Claude for Government no longer delivers the plugin. The administrator starts the process by clicking the plugin's remove icon and saving the change.